**Switch conversations without quitting Claude Code?**

*I always exit Claude Code and relaunch it when I want to go back to a different conversation. Is that really the only way?*

Quitting isn't necessary. Claude Code 1.0.27, released on June 18, 2025, added the `/resume` slash command, which switches conversations from within Claude Code itself. While a session is open, type:

```
/resume
```

Because it is a slash command, you enter it at the Claude Code prompt, not in your shell. To confirm that your installation is 1.0.27 or newer and so includes `/resume`, run `claude --version` from the shell.